An engineer at a weather data company has a Go service that loads its AWS credentials once at startup and shares them among its components. She is adding Claude through the `aws` package of the Anthropic Go SDK and wants the new client to sign requests with those same credentials.

The field she needs is `AWSCredentials` on `aws.ClientConfig`. Version 2.23.0 of the SDK, released on 2026-12-16, added it so that a program can sign with AWS credentials it has already loaded. She upgrades to 2.23.0 or later and sets `AWSCredentials` in the `aws.ClientConfig` for her client.

Another AWS-related change came in the same version: it added IAM user and root user caller types for Amazon Bedrock.